**Q: First time building a P&L with Anthropic's finance plugin. Is there any accounting guidance in it on breaking revenue into categories?**

There is, under the term revenue disaggregation. The plugin's financial-statements skill lists it among its common presentation considerations for the income statement. According to the skill, ASC 606 requires disaggregation of revenue into categories that depict how the nature, amount, timing and uncertainty of revenue are affected by economic factors. The skill's own income statement template shows three revenue lines above total revenue: product revenue, service revenue and other revenue. The skill also warns that it does not provide financial advice and that qualified financial professionals should review statements before use in reporting or filings.